**`model_id_prefix` and `model_id_overrides` on Amazon Bedrock**

`inference.model_id_prefix` sets the text that a self-hosted Claude Managed Agents server puts before each model ID on Amazon Bedrock. The default is `us.anthropic.`, which names a cross-region inference profile. A different prefix selects another family of profiles.

```yaml
inference:
  provider: bedrock
  region: us-east-1
  model_id_prefix: global.anthropic.
  model_id_overrides:
    claude-opus-5-6: us.anthropic.claude-opus-5-6
```

`inference.model_id_overrides` works on individual IDs, mapping a Claude API ID to the ID in your account.